**Test plan for an application's Claude bash tool handler**

An application that offers Claude the bash tool (`bash_20250124`) needs a handler: the code that takes a `tool_use` block from a Claude API response, acts on it in a bash session, and builds the `tool_result` block to send back. Claude sets two possible input fields. `command` holds the bash command and is required unless `restart` is used. `restart` is optional and is set to `true` to restart the session. The following cases cover both fields.

1. **Both output streams.** Send a command that writes to stdout and to stderr. The `tool_result` should carry the two together.
2. **Directory persistence.** Send `{"command": "cd /tmp"}`, then `{"command": "pwd"}`. The second call should report `/tmp`, because one bash process stays alive across tool calls.
3. **Variable and file persistence.** Export a variable and create a file in one call, then confirm that both exist in the next call.
4. **Several calls in one response.** Feed the handler a response with three `tool_use` blocks. It should run them in order in the same session and place all three results in one `user` message.
5. **Restart without a command.** Send `{"restart": true}`. The handler must accept input that has no `command`, kill the shell process, start a new one, and return a `tool_result` confirming the restart.
6. **Clean state after restart.** Repeat `pwd` and the variable check. The earlier working directory, the environment variables and any running processes should be gone.
7. **Loop continuation.** After a result goes back, Claude either requests another command in the same session or answers with text. Test the loop with each kind of reply.